The key that powers a bakery chain's ordering assistant handles customer messages without trouble, so the developer reuses it to fetch token totals from `/v1/organizations/usage_report/messages`. The reporting call gets nowhere.

The cause is scope. That key is limited to one workspace, and the legacy Usage and Cost API does not work with any key scoped to a single workspace, workspace keys included. The endpoint is part of the Admin API and accepts these credentials:

1. a Console Admin API key
2. an access token carrying the `org:admin` scope
3. a personal or service account key scoped to the organization

The third kind is only as powerful as its owner, since it has the permissions of the user or service account it belongs to. The developer swaps one of the three into the reporting script.